`:errored` marks a request that failed inside a Message Batch in the Claude API Ruby SDK. For such a result, the error type is nested two levels down, at `result.error.error.type`. The repeated `error` is intentional. `result.type` only says that the request errored, while the nested field says which type of error occurred.

```ruby
result = entry.result # entry comes from results_streaming
if result.type == :errored
  puts "[#{entry.custom_id}] #{result.error.error.type}"
end
```